**A bootstrap server cannot pin the proxy**

Delivering a proxy setting through a bootstrap server's response does not pin a proxy in Claude Desktop on 3P, because the app disregards the proxy keys there. An administrator has to place the setting in an MDM profile, in registry policy, or in a local configuration file. The restriction covers both pinning keys supported by Claude Desktop 1.44121.1 and later: `egressProxyUrl` and `egressProxyPacUrl`.